Once a breakout folder in `02-breakouts/` has its tools and prompt set in `config.py` and some JSON in `data/`, the remaining step in Anthropic's Agent SDK workshop repository (anthropics/agent-sdk-workshop) is to run it. The folder's name identifies which breakout to start, so a folder called `my-agent` is launched like this:

```bash
./workshop breakout my-agent
```

The general form of the command is `./workshop breakout <name>`.